Narrowing Compliance API session results to particular people is possible for cloud sessions only. The remote session list accepts a filter on users, while the local list of sessions from users' machines offers none. Fetching sessions across a whole Claude Enterprise organization needs no preliminary lookup. To use the remote filter, a caller first needs the relevant user IDs, and those come from the List organization users endpoint.